On the fine-tuning side, the Adaption plugin for Claude does three things. Users can browse the base models that are available, ask for recommended hyperparameters for a particular dataset, and launch training runs and follow their progress. Adaption's training runs are called AutoScientist runs, and Claude starts and monitors them on the user's connected Adaption account.